**When a custom tool shares a name with a browser action**

Imagine a Claude API request that declares the browser use tool alongside your own custom tool called `find`. The browser toolset has a `find` action too, so routing code that reads only `name` can't tell which of the two Claude called. Browser calls carry an extra field, `"toolset_name": "browser"`, that settles the question. To send each `tool_use` block to the right handler, dispatch on `toolset_name` and `name` together.